**Invite link availability by Claude plan**

The invite link, which lets teammates join a Claude organization without individual email invitations, starts in a different state depending on the plan:

- **Team plans:** enabled by default for new organizations.
- **Enterprise plans without SSO:** disabled by default, so it has to be turned on first.
- **SSO organizations:** not available.